A video-captioning vendor has just onboarded a broadcaster. The broadcaster's requests include its user profile ID, yet they come back with a 400 error whose `error.details.error_code` is `storage_not_approved`.

In a Claude Platform workspace with Enterprise Frontier Safeguards (EFS) on, approval errors like this one can come from an inactive feature. The vendor looks at two features of the broadcaster's approval: `storage` and `human_review_exemption`.

If either one is still `inactive` after a few minutes, the vendor follows the fix for an inactive feature. That fix begins by checking whether the broadcaster was marked while the vendor had only the zero data retention (ZDR) terms, since such a mark leaves `storage` set to `inactive`.

If both features are `active` and refusals continue a few minutes later, the vendor asks its Anthropic account team.